**`allowedTools` with `permissionMode: "dontAsk"`**

Pairing `allowedTools` with `permissionMode: "dontAsk"` gives a locked-down agent in the TypeScript Claude Agent SDK:

```typescript
const options = {
  allowedTools: ["Read", "Glob", "Grep"],
  permissionMode: "dontAsk" as const
};
```

With these options, `Read`, `Glob` and `Grep` calls are approved, apart from reads from network paths and the actions that no permission mode auto-approves. Every other call that would prompt is denied instead. One exception remains on the denial side: a mod you installed can still approve some of those calls.